A ticketing company for concerts switches its seat-map MCP server to HTTPS, using a certificate from a public certificate authority (CA). The developer updates the route in the Claude Enterprise MCP tunnel stack and assumes that public certificates are trusted automatically, as in a browser.

They aren't by default. In the configuration of `mcp-proxy`, the stack's proxy, `upstream.tls.include_system_cas` starts as `false`. Every `https://` route needs one of two settings:

- `upstream.tls.include_system_cas: true` makes the proxy trust public CAs and any CA that you added to the image.
- `upstream.tls.ca_file` gives the path of a CA bundle that verifies `https://` routes. It has no default, and you must mount the bundle in the proxy's container.

A publicly signed certificate fits the first option:

```yaml
upstream:
  tls:
    include_system_cas: true
```

On a running install, apply the change after the edit.